**What happens to tools when a captured Claude API request is sent again**

Testing preserved thinking means resending saved Messages API requests and seeing whether their old `thinking` blocks are still accepted. On Claude Fable 5.2 and 5.1, Claude Mythos 5.2 and 5.1, Opus 5.5+, Sonnet 5.5+ and Claude Haiku 5.5, each block's `signature` records the `system` prompt, the tool set and the messages before it, and the API requires a match. Tools play three separate parts in such a replay.

*The application's own tools.* These stay idle. Their results were saved in the captured messages, so the replay has nothing to execute.

*Server-side tools.* Web search, code execution and MCP connectors are different, because the API runs them. When a captured request declares one and the model calls it, the tool executes a second time.

*The tool definitions.* The `tools` array is evidence under test. Deleting an entry to keep it quiet changes the compared prefix, and each replayed request then reports a `tool_set_changed` break that the real application never caused. The setting to change is `tool_choice`: the check doesn't compare it, so it can be `none` while the array stays exactly as captured.

The replay script `drop_block_probe.py` follows that rule. Any request that declares tools gets `tool_choice` set to `none`, which blocks calls to server-side tools and to the harness's tools alike. The script also lowers `max_tokens` to 16 by default. A short output is enough because the API settles whether the blocks match before it produces the first output token.

| Part of the request | Compared by the check? | Treatment in a replay |
|---|---|---|
| `tools` | Yes | Leave unchanged |
| `tool_choice` | No | Set to `none` |